A "report a bad summary" button is up for removal in a mining company's mineral rights dashboard. The reasoning in the pull request: Claude was trained on the company's corrected lease summaries last month, so the button has served its purpose.

The reviewer should push back. That training was fine-tuning, the retraining of Claude on a curated dataset, currently available only through Amazon Bedrock, and it is not a one-time process. As Claude continues to generate summaries, new examples where it has underperformed can be added iteratively, refining its capabilities further. Over time this continuous feedback loop produces a model that is highly specialized for the company's legal summarization tasks.

The button can supply that loop. Each flagged lease, stored with its original text and a corrected summary, becomes a candidate example for the next round of fine-tuning.